After several amendments, a lawyer needs to see where each clause stands today and which document last touched it. A four-column table answers this: Provision names the clause, Current position summarizes it in plain English, §Ref gives the section number, and Last changed shows an amendment number with its date. A clause that was never altered shows "Base agreement" in that last column. The table is called "Net current state" and appears in the Mode 1 summary produced under amendment-history, a skill in Anthropic's claude-for-legal commercial-legal plugin.